A sales representative wants to ask Claude to pull up "the spring territory deck" without hunting for its link, and later to start a brand-new presentation for a prospect. He has connected the Google Slides plugin and wonders whether that is enough.

On its own, it is not. With the Google Slides plugin, Claude works on presentations that the user links to, so he can supply a link to the territory deck and have Claude read or edit it. Finding a presentation by its name, or creating a new one, calls for a second connection: Google Drive. Once he connects Google Drive as well as Google Slides, Claude can find the territory deck by name and create the new presentation for the prospect.